**One disputed field stops the upgrade**

To handle exam-week traffic, someone running a flashcard app's study agents changed the number of server replicas outside Helm. Weeks later, a colleague upgrading self-hosted Claude Managed Agents on Kubernetes sees Helm report a conflict on `.spec.replicas` and considers reinstalling.

A reinstall isn't the fix here. The conflict means that something other than Helm made the most recent change to the replica count. Read Helm's message and check which fields it lists. If `.spec.replicas` is the only one in conflict, run the same command again with this flag appended:

```bash
--force-conflicts
```

The condition matters: this fix is for the case where the replica field stands alone in the conflict, so confirm that before adding the flag.